**Rolling out Claude Enterprise: the admin's starting material**

An administrator who brings Claude to an organization works in four areas: identity, governance, spend, and enablement. Claude Academy collects admin resources for all four on a page titled "Set up and govern Claude."

The first resource listed under "Start here" is the enterprise admin guide, which treats a Claude Enterprise plan rollout as four phases:

1. Technical setup
2. Launch
3. Enablement
4. Scaling adoption

Launch is therefore the second phase of four. Two phases come after it, so an admin who plans only up to launch day has covered half of the guide's sequence.

Next to the guide is a course for admins, offered under the heading "Make your rollout decisions." It is self-paced and teaches the five decisions that shape a Claude Enterprise rollout. It also shows how to record those decisions in a rollout plan. The two numbers belong to different resources: the guide has four phases and the course has five decisions.

Identity, the first of the four areas, is covered by Help Center reference articles. An admin setting up Claude for an organization handles single sign-on (SSO), provisioning, roles and permissions, and members and seats. The matching articles are "Set up single sign-on (SSO)," "Set up provisioning," "Roles and permissions," and "Manage members and seats." A fifth article, "Before you turn on single sign-on (SSO) or provisioning," covers the stage before either of those two features is enabled.